**Design note: the two extra databases, `_restored` and `_upgraded`**

An operator of self-hosted Claude Managed Agents can meet two PostgreSQL databases named after the main one with a suffix. They call for opposite handling.

**`<database>_restored` in a backup test is disposable.** You check a backup by loading it into this second database and deleting the database afterward. No server is started on it, the live deployment keeps running, and a load that finishes with no error is a pass. On Kubernetes, one statement serves two purposes. After a failed load, you fix the cause, run it, and repeat the create and load steps. After the test, the database administrator runs it as cleanup:

```sql
DROP DATABASE <database>_restored;
```

On Docker Compose, a good load prints `DROP DATABASE` and `CREATE DATABASE` with no error following. A failed one needs only a fix and a rerun of the same load command. Cleanup is:

```bash
docker compose exec -T postgres sh -c 'psql -U "$POSTGRES_USER" -d postgres -c "DROP DATABASE ${POSTGRES_DB}_restored"'
```

**`<database>_upgraded` after a real restore is not disposable.** It keeps what clients wrote between the backup and the restore, which the restored database lacks. Dropping it can't be undone, so it stays until you're sure that those records aren't needed. At that point, a database administrator on Kubernetes connects to the `postgres` database and runs:

```sql
DROP DATABASE <database>_upgraded;
```

On Docker Compose, the command runs in the old Compose directory:

```bash
docker compose exec -T postgres sh -c 'psql -U "$POSTGRES_USER" -d postgres -c "DROP DATABASE ${POSTGRES_DB}_upgraded"'
```

The two Compose commands differ only in the suffix, so read it before you run either one.